A prompt-cache probe, the script that sends one representative Claude API request twice to test caching, has real costs. It spends real tokens, and it may execute the project's tools. It should therefore run only with approval for that spend. If the tools in the request mutate state, the probe should be pointed at a scratch environment so that any changes land there.